**Q: My first Claude Compliance API request succeeded with no version header at all. Safe to keep shipping it that way?**

Not safe. One success tells you only about the endpoint you happened to call. When a request omits `anthropic-version`, Compliance API endpoints split into two groups: some refuse it with a 400 `invalid_request_error`, and the others go ahead and process it as version `2023-06-01`. Your request landed in the second group, so it was handled as `2023-06-01`, a version you never chose. The next endpoint you add might be in the first group.

Send the header on every call, set to an available version, and the same code will work on every endpoint:

```bash
-H "anthropic-version: 2026-10-21"
```